Two questions come up before sending source material for cited answers in the Claude API: how the document reaches the request, and what kind of document it is. For delivery, a developer either includes it in the message itself (text, base64, or URL) or uploads it with the Files API and passes the resulting `file_id`. For the kind, the citations feature supports exactly three options, named plain text, PDF, and custom content. Citations return the exact passages behind Claude's claims so that answers can be checked.